If External Storage doesn't pass verification during a call to the Claude API's beta Create Workspace endpoint, the call has no effect. The items that need correcting are given in `failed_checks`, so that is the place to look before trying again. The storage in question is set under `inference_data_privacy`, a field that needs the `efs-2026-10-01` beta header value. Such a failure carries status 400, with `error.details.error_code` equal to `storage_verification_failed`.